An operations analyst gets a message from a colleague that contains the identifier of one notice from Anthropic and asks him to look at it. He has no need to go through every notice sent to his organization, since he wants only that item.

The call that fits is Get Review Notice, part of Anthropic's beta Compliance API. It reads one review notice:

```
GET /v1/compliance/review/notices/{notice_id}
```

He replaces `{notice_id}` in the path with the identifier he was given and sends a GET request. The path extends that of List Review Notices, `GET /v1/compliance/review/notices`, which lists Anthropic's notices to the organizations that an API key can reach. The list endpoint covers many notices, while Get Review Notice reads the single one named by `notice_id`.